Daniel, a technical writer, bought a new mouse, and now a single flick of the wheel throws him far past the paragraph he wants in a long Claude Code response. Changing the system-wide mouse setting would slow down every other program he uses.

Claude Code has its own adjustment for this. The `/scroll-speed` command tunes mouse wheel scroll speed interactively, and it takes no arguments.

```
/scroll-speed
```

Two restrictions decide whether Daniel can use it. The command is available only when Claude Code is in fullscreen rendering, so he has to be using that display mode. It is also unavailable in the JetBrains IDE terminal. If he runs Claude Code inside a JetBrains IDE, he can't adjust the speed there with `/scroll-speed`, and he would need a different terminal with fullscreen rendering.